Claude Fable 5.2's use of subagents, the helper agents it starts through a subagent tool, follows no set rate. The harness and the tasks determine how much it delegates. Anthropic tested it on short tasks with a minimal subagent tool, and there it rarely started a subagent. In an agentic coding product whose prompts invite delegation, the same model delegated readily.